Workflows are the generally recommended starting point for applications built with Claude: implement them wherever possible, and resort to agents only when agents are truly required. A workflow is a predefined series of Claude calls, and an agent has Claude plan its own tool use. The reasoning is that an engineer's primary goal is to solve problems reliably, and users probably don't care whether the product contains a fancy agent.